Home brewers chat with a recipe coach through a full brew day, going quiet for forty minutes at a time while the mash rests. The app resends a long style guide with each message, and its developer deletes old turns by hand as the chat grows.

Prompt caching suits the repeated guide. It comes in two durations, 5 minutes and 1 hour, and the 1-hour option matches those long pauses. Both are generally available (GA) on the Claude API, Claude Platform on AWS, Amazon Bedrock, Google Cloud Vertex AI and Microsoft Foundry.

For the growing history, compaction and context editing exist on the same five platforms, but in beta rather than GA. One gap affects model choice: Claude Fable 5.2 and Claude Mythos 5.2 are not listed on Amazon Bedrock for on-demand, background or keep-tail compaction, so the developer should not count on those forms there.